A workshop helper walking between tables finds three attendees stuck on three different error messages during setup.

Each one has a set fix in the StockPilot workshop, found in the `agent-decomposition` folder of anthropics/cwc-workshops.

The first attendee sees `error: agent 'starter' not deployed`. The agent has to be deployed to Claude Managed Agents first:

```bash
uv run deploy starter
```

The second sees `FileNotFoundError: data/products.csv`. The simulated inventory data is generated by the seed command:

```bash
uv run seed
```

The third sees `anthropic.AuthenticationError`. This means `ANTHROPIC_API_KEY` is not set in `.env`. The setup steps create that file with `cp .env.example .env`, and the attendee then adds the key to it.